The life sciences plugin for Anthropic's Claude Science includes analysis skills and tools for genomics, single-cell, proteomics, structural biology, cheminformatics and more. Claude Science also reads literature and can query 60+ scientific databases, so that users can pull what they need without learning each one. It can connect to domain-specific open models as well.